**Tired of ferrying data between systems**

Wei works in sales operations at a software reseller. To get help with the weekly deal review, he keeps copying information out of the team's tools and pasting it into Claude Cowork. He would rather have Cowork reach those tools itself, provided he decides what it can touch.

Connectors are the feature for this. They let Claude Cowork work directly with a user's systems, and Cowork is more powerful when it does. The user controls permissions and access, so Wei stays in charge of what is connected.

To set them up, he navigates to **Customize → Connectors** in Cowork and connects his tools there. In the pipeline review workflow, this is part of the initial setup, along with choosing a working folder for the files.